**Where to change network access, variables, or setup for cloud sessions**

Changing what network access a Claude Code cloud session has, giving it environment variables, or adding a setup script all happen in the same place. These three settings are stored together as a saved configuration, and each cloud session (a Claude Code session on cloud infrastructure) runs inside one. Claude Code calls this configuration a cloud environment.